Features that run a session in the cloud are off for as long as a Claude Enterprise organization has the HIPAA configuration applied, the setting that brings local Claude Code and Cowork sessions under its Business Associate Agreement with Anthropic. Hosting cloud sessions on the organization's own infrastructure is no exception, since self-hosted environments are rated Not available. So are cloud scheduled tasks, Cowork in the cloud (started on the web or in the Claude mobile app), Claude Code in the Claude mobile app, and Claude Code cloud sessions begun with `claude --cloud`, from Claude Desktop or from Claude Code on the web.